**Claude Desktop on 3P at first launch**

Claude Desktop on 3P is the app running on third-party inference, with the organization's configured provider. In an MDM deployment, the installer goes to enrolled devices through the organization's standard software-distribution mechanism. When the app launches, it reads the managed configuration and detects the inference provider and credentials. The sign-in screen then offers users the option to start in Claude Desktop on 3P.